**Q: My Zoom Video SDK for Web join fails with `Session does not exist`. That means my token is bad, doesn't it?**

No. The Video SDK for Web reference in the partner-built Zoom plugin attributes that error to the host not having started yet, and a token problem has its own error. It lists three common join errors:

| Error | Cause | Solution |
|---|---|---|
| `Invalid signature` | JWT expired or malformed | Generate new signature |
| `Session does not exist` | Host hasn't started yet | Show "waiting" message, retry |
| `Permission denied` | User denied camera/mic | Request permission again |

In your case, display a "waiting" message and retry the join. Generating a new signature is the fix for `Invalid signature`, and asking for camera or microphone access again is the fix for `Permission denied`.